An operations manager at an advisory firm has been asked a practical question by the partners: before anyone tries an AI tool, does it link to the software that the firm already pays for? The firm uses Orion and Wealthbox, and one partner also works in Wealth.com.

All three appear among the connectors in Claude for Financial Advisors, the plugin from Anthropic that bundles advisor skills with new connectors to portfolio platforms, CRMs and planning tools. The connectors that Anthropic names include BlackRock, Addepar, Envestnet, iCapital, Orion, Wealthbox, Wealth.com and Zocks. The manager can compare the firm's software inventory against those eight names and report which products match. Anthropic introduces the names with the word "including," so the list is not presented as a complete one.